A museum audio-guide assistant on the Claude API defines a large set of tools, and curators reword its system prompt whenever an exhibit changes. The developer asks how much cached work each edit throws away.

The prompt cache has three tiers rendered in order: tools, system, messages. Changing the system prompt content preserves the tools cache but invalidates the system and messages caches. Three other changes have the same footprint:

- changing `speed`;
- toggling web search;
- toggling citations.

After any of these, the tool definitions remain cached, while the instructions and the conversation so far are processed again. That makes such changes costlier deep into a long visitor chat, where the messages tier is large. Applying curator edits and these toggles at the start of a session, instead of flipping them turn by turn, avoids repeatedly losing the conversation's cache.